**Worked Example: From an Address to an Analysis with TreppMCP**

Suppose an analyst has the street address of a commercial building and wants to understand the property and the debt connected to it. The analyst works with an AI agent that has TreppMCP, Trepp's connector for commercial real estate and structured finance intelligence.

1. **Resolve the property.** The data layer of TreppMCP covers commercial properties, loans, CMBS (commercial mortgage-backed securities) deals and bonds, and it can resolve a property by address.

2. **Drill in.** With the property identified, the agent can look at financials, occupancy and leases. For the debt, the data layer offers loan terms, servicing and watchlist status, collateral exposure and bond-level detail.

3. **Screen a wider population.** To see the building among others, the agent screens by geography and property type. Performance, vintage and deal structure are the other screening criteria.

4. **Run analytics.** The analytics layer supplies benchmarking, comparables, market aggregates, risk and performance measures, and cash flow analysis. These are callable capabilities that the agent composes into a workflow. They are not static reports.

The steps cross from property data to loan data to securitization data. Every TreppMCP tool shares a consistent schema, along with common identifiers that link those three kinds of data. Trepp says this design lets multi-step workflows compose naturally and lets results reconcile across domains.